**Does forking a Claude message thread avoid re-uploading the history?**

It does not. Both ways of branching from an SDK helper's message thread (beta server-side conversation storage on the Messages API) send every message again in a fresh create request, so neither saves the upload. The choice depends on reasoning blocks instead. A copy made with `fork` carries all `thinking` and `redacted_thinking` blocks with it. If those must be dropped, for instance because new `tools` or `system` values invalidate them on Claude Fable 5.2 or Claude Sonnet 5.5, the route to take is the helper's `params`, with the blocks removed from `messages`.